Priya owns the Claude for Government organization for her agency's research bureau, one of several organizations in the same tenant. The bureau's log team wants a record of admin activity for the bureau alone, with nothing from the other organizations mixed in.

An organization-level key for the Claude for Government Compliance API, the read-only feed of audit events, gives exactly that scope. In the organization admin portal, Priya goes to **Settings > Admin API keys** and creates a key with **Compliance activity feed** selected. The key is shown only once, so she copies it right away.

The scope belongs to the key itself. It returns events for that one organization regardless of who holds it, so passing it to a tenant administrator does not widen the results. Covering every organization takes a separate key created in the tenant admin portal.